**Q: I've spent months building up memory, skills and connectors in the Claude app. Presumably Claude Duet is a fresh start and I rebuild all of it?**

You don't have to rebuild it. Claude Duet, Anthropic's proactive agent in research preview, runs on your existing Claude account, and that includes your memory, skills and connectors. The memory, skills and apps you have in the Claude app are present from the first message you send to Claude Duet. It is a standalone app, but it draws on the same account, and your conversation with it is kept in one thread.